While checking a data team's Linux server, Farid finds that Claude Code has been running shell commands with no restrictions, although the company policy turns restrictions on. A required package was never installed on that machine.

The restriction is Bash sandboxing, and the missing piece of his managed policy is `sandbox.failIfUnavailable`. Without that key, Claude Code runs Bash commands unsandboxed when sandboxing fails its startup check. Farid adds it:

```json
{
  "sandbox": {
    "enabled": true,
    "failIfUnavailable": true
  }
}
```

Claude Code now exits when sandboxing fails the startup check, as with a missing `bubblewrap` or `socat` package. If sandboxing fails later in a session, Claude Code refuses sandboxed commands. After such a later failure, excluded commands and commands a developer types after `!` can still run.

These settings also make Claude Code exit at startup on native Windows.